Printing Claude's thinking summary and its answer from one stream means looping over events with the Anthropic Python SDK. Inside the `with client.messages.stream(...) as stream` block, the loop keeps events whose type is `content_block_delta` and branches on `event.delta.type`. Reasoning text comes from the `thinking` attribute of a `thinking_delta`, and answer text comes from the `text` attribute of a `text_delta`.

```python
client = anthropic.Anthropic()

with client.messages.stream(
    model="claude-opus-5-6",
    max_tokens=20000,
    thinking={"type": "adaptive", "display": "summarized"},
    messages=[{"role": "user", "content": "Find the GCD of 1071 and 462."}],
) as stream:
    for event in stream:
        if event.type == "content_block_delta":
            match event.delta.type:
                case "thinking_delta":
                    print(event.delta.thinking, end="", flush=True)
                case "text_delta":
                    print(event.delta.text, end="", flush=True)
```